A developer who wants a Linux program to carry Zoom meeting capabilities, either as a headless meeting bot or as part of a server-side integration, can find instructions inside the Zoom plugin for Claude. That plugin is partner-built and lives in the anthropics/knowledge-work-plugins repository on GitHub. The relevant document is the Zoom Meeting SDK (Linux) guide, stored at the path `partner-built/zoom-plugin/skills/meeting-sdk/linux/linux.md`.